`ant apply` creates a Claude Managed Agents agent from a Markdown file. In the quickstart for a self-hosted server, the file is `quickstart-agent.md`. Its YAML front matter sets the agent's name, model and tools, and body text follows:

```markdown
---
name: Quickstart agent
model: claude-opus-5-6
tools:
  - type: agent_toolset_20260401
---

You are a helpful assistant.
```

Save the file, then run the `ant` CLI against it:

```bash
ant apply --yes quickstart-agent.md
```